**Q: I took a dozen good photos at the job site. The proposal-builder skill in Anthropic's Small Business plugin can work out the square footage from those, right?**

Not unless something in frame gives scale. The skill's gotchas file tells Claude not to estimate a quantity from a photo without a reference object. Photos establish make, model, condition and access, but not size, and a square-footage guess that is 30% low turns a profitable job into a loss you cannot renegotiate. Claude is meant to ask you for the number or price per unit, as in the file's example:

```
Square footage not determinable from the photos — nothing in frame for scale.
Two options: give me the number, or I price it per-unit and add a line that
adjusts on field verification.
```